Chris Collard, Product Manager at Grab, explained in Anthropic's customer case study why the super-app needed a new approach to merchant support. "One of our challenges stems from our rapid growth and extensive merchant network across Southeast Asia," he said. "We identified a crucial need: providing consistent, high-quality support to our merchant partners at scale." Grab addresses this need with its Merchant AI Assistant, which runs on Claude.